**Approval requirements on Claude Tag domain entries**

An approval requirement is a setting on a Claude Tag domain entry, a Bundle rule that applies to matching requests. The Claude Tag API (beta, Claude Enterprise organizations only) can't set it, so the entry is read-only. In API responses, an entry that requires approval appears as a block entry, and it refuses requests as a block entry does. No field distinguishes it from other read-only block entries.